A software consultancy is trialing its screening server for Claude in a watch-only setup. The developer wants to see which actions Claude attempts, and is puzzled when one colleague's upload is refused during what should be a harmless trial.

The setup is shadow mode in Inference hooks, a Claude Enterprise feature. In this mode the AI security server returns verdicts on live traffic and a deny blocks nothing. With **Validate tool calls** on, the server also receives tool call frames, which carry the tool calls in Claude's responses, and no tool call is blocked. That switch works only while **Check prompts and tool calls** is on.

Uploads have a small exception. With **Check files** (beta) on, a few files are still refused in shadow mode, for example if Anthropic can't read the organization's settings. A refused upload during the trial therefore doesn't mean that the server's denies are being enforced.